Fine-grained tool streaming is a Claude API feature that sends a tool's input to the client as Claude generates it, with no server-side buffering or JSON validation. Its model support is listed as "All models", so it is available on every Claude model. A developer turns it on by setting `eager_input_streaming` to `true` on a user-defined tool and enabling streaming on the request.